A program coordinator is gathering material so the engineers can choose a valve body design next week. She needs a checklist of what to collect and where cost figures should come from.

The inputs to the `trade-study-report` skill in Claude for Manufacturing make that list:

- The trade study matrix of criteria, weights and options, in Excel or Word, or defined in conversation.
- Analysis results per option, such as simulation reports, test data and spreadsheets.
- The requirements and constraints document in Microsoft 365.
- Prior trade studies, used for format and precedent.
- The plant's memo template, captured under `## Plant context` during the `onboarding` skill.
- Cost per option: NetSuite standard cost, Infor M3 last purchase price, or estimates.

A variant manifest from the `design-space-explore` skill is a further input when one exists. Without a connected ERP, she can collect estimates for cost.